**Q: I wrote my Agent Skill's description as "I can help you process Excel files" so that it sounds friendly. Any problem with that?**

Yes, rewrite it in third person. The `description` from the Skill's `SKILL.md` frontmatter gets injected into Claude's system prompt, and an inconsistent point of view there can cause discovery problems, where discovery means Claude finding the Skill for a task.

Switching to second person doesn't fix it: "You can use this to process Excel files" should be avoided as well. A version with the right voice is "Processes Excel files and generates reports". Always use this third-person form, and add the situations in which the Skill should be used.